The groundskeeper at a golf course wants to approve each sprinkler cycle that an agent proposes. The developer wired up an approve button, but after a tap the valves stay shut and the agent keeps waiting.

The button does half the job. In Claude Managed Agents (beta), a tool call whose `evaluated_permission` is `ask` is approved or rejected with a `user.tool_confirmation` event. In Python, where `event` is the tool call event:

```python
client.beta.sessions.events.send(
    session.id,
    events=[
        {
            "type": "user.tool_confirmation",
            "tool_use_id": event.id,
            "result": "allow",
        },
    ],
)
```

Use `"deny"` to reject the call. The sprinkler command is a custom tool, meaning that it runs in the course's own system, and confirming it doesn't execute it. After allowing the call, the app must still open the valves itself and send back a `user.custom_tool_result` with the outcome.